A pre-commit security scan, a pre-PR accessibility audit and license-header verification across a repo are all useful in many workflows, yet none needs to fire on every code change. In Claude Code such checks are called on purpose once the artifact exists, which means the developer must remember each call. A check that ends up running after every change should be embedded in the skill producing the work or chained from another skill. Delba de Oliveira's July 22, 2026 article calls the deliberately invoked pattern standalone.